**Replaying Bundle attachments from the Activity Feed**

Reconstructing which Claude Tag Bundles a Slack channel has takes three event types. Add a Bundle on each attach and drop it on each detach, reading the channel's agent ID from `scope_id` because these events do not place it in `agent_id`. Clear the whole list when the channel is removed, since removal detaches every Bundle without individual events. The names are `ccr_agent_proxy_profile_bound` (all that an attachment through the Claude Tag API records), `ccr_agent_proxy_profile_unbound` and `ccr_agent_deleted`.